A developer adding a night theme to an astronomy logbook web app has a habit of turning every icon white on dark backgrounds. After switching the "Sign in with Claude" button to its dark version, he is about to give the logo the same treatment.

The logo should be left as it is. On the Claude button for Claude Platform OAuth, a beta service, the Claude logo is `#D97757` in the light button and `#D97757` in the dark one. The `claude-button-dark` class changes the background, hover background, text and border, and has no effect on the logo, whose color comes from a rule shared by both versions:

```css
.claude-button path {
  fill: #D97757;
  stroke: none;
}
```

Colors are among the parts of the look that developers may not change, so his white-icon rule needs to exclude this logo.